**Q: Does MCP have anything for durable async work, or is that still just an idea? What's it called?**

It exists and is called Tasks. Tasks is the Model Context Protocol's existing foundation for durable asynchronous execution. It is provided as an extension with this identifier:

```
io.modelcontextprotocol/tasks
```

The specification document is SEP-2663, titled "Tasks Extension". Note the word extension: the MCP Tasks and Events Working Group charter lists stabilizing Tasks and promoting it into the core MCP protocol as work the group is chartered to do, so the charter treats Tasks as an extension and not yet as part of the core protocol.